A streaming-video company keeps its Claude configuration in a repository, and a nightly job syncs the permitted hosts for every Slack channel. The reliability team asks to include the host rules tied to its on-call setup, and the developer expects to add one more ID to the job's list.

That collection of rules has to be handled differently. The job uses the Claude Tag API, a beta for Claude Enterprise organizations only, to manage Claude Tag Bundles. A Bundle holds domain entries, which allow or block Claude's network requests to named hosts. The API can't change every Bundle: some are editable only in claude.ai, and the Bundle that an on-call setup attaches is one of them.

The developer should leave that Bundle out of the job's write operations. When the reliability team needs a different set of hosts there, the change is made in claude.ai.